`inferenceVertexCredentialsFile` is a string configuration key for Claude Desktop on 3P when the app uses Claude models on Google Cloud's Agent Platform (formerly Vertex AI). Labeled **GCP credentials file path**, it holds the full path to a service-account JSON file. The key has been available since Claude Desktop 1.2581.0. When an administrator leaves it unset, Application Default Credentials are used in place of a service-account file.